CodeRabbit, a code review platform that uses Claude, is credited with two headline results in Anthropic's case study of the company. The first concerns speed: code delivery became 86% faster, moving from days to hours. The second concerns quality: code review issues were reduced by over 60%. Both figures are presented as outcomes of CodeRabbit working with Claude.